**Q: Where do I find the links Claude got from a web search, and is `content` always a list of them?**

Look for blocks with `type: "web_search_tool_result"` in the `content` array of the Claude Messages API response. Each has a `caller`, a `tool_use_id` string and its own `content` field, which takes one of two shapes.

One shape is an array of `web_search_result` items. Every item has a `url`, a `title`, an `encrypted_content` string and a `page_age` that is a string or null. The links are in `url`.

The other shape is a single object with `type: "web_search_tool_result_error"` and an `error_code`. Check which shape you received before iterating, because the error case is an object and not an array.